Priya builds the front end for a furniture configurator. She tried importing the Claude Agent SDK into her React bundle so that Claude could ask shoppers questions right on the page, and she couldn't see where the agent was meant to run.

It runs on the server. The Claude Agent SDK launches the Claude CLI as a subprocess, which means that `query()`, the call that starts the agent, executes server-side. So does `canUseTool`, the callback that fires when Claude calls a tool such as `AskUserQuestion`.

Anthropic's AskUserQuestion HTML previews demo, written in TypeScript, shows the split that Priya needs. A Node.js server using the `ws` library holds `query()` and `canUseTool`, a React 18 client draws the questions, and a WebSocket connection carries prompts, questions and answers between the two.